# Briefing: Who Supports a New Hire in the `/onboarding` Plan

The `/onboarding` skill of Anthropic's HR plugin, found in the anthropics/knowledge-work-plugins repository on GitHub, generates a plan whose Key Contacts table names four people. This briefing shows where each of them appears.

**The manager** is the contact for day-to-day guidance and has the largest share of Day 1. The template schedules the manager for welcome and orientation at 9:00, company overview and values at 1:30, and role expectations and the 30/60/90 plan (goals for 30, 60 and 90 days) at 3:00. Manager and team both attend the welcome lunch at 12:00, which follows team introductions at 11:00.

**The onboarding buddy** handles questions, culture and navigation. The skill recommends assigning one, and its stated reason is that "Having a go-to person who isn't their manager makes a huge difference." The buddy can appear at 10:00 on Day 1, when IT or the buddy runs the IT setup and tool walkthrough.

**The IT contact** covers tool access and equipment.

**The HR contact** answers for benefits and policies.

One Day 1 slot belongs to the new hire alone: at 4:00 there is free time to explore tools and docs.

Assigning the buddy happens before the start date, as one item on the Pre-Start checklist. The other five items on that checklist are:

- ordering the laptop, monitor and peripherals;
- setting up email, Slack and accounts for the role's tools;
- preparing a desk or remote setup instructions;
- adding the person to the team calendar and recurring meetings;
- sending a welcome email that gives the start date, time and logistics.